Maurice Rochau, Senior Product Manager at Grafana Labs, said of building Grafana Assistant: "Integration with Claude is easy due to the available docs and best practices." The assistant's main models were Claude Sonnet 3.7 and Claude Haiku 3. Anthropic's case study added a second factor, Grafana's open-source nature. Extensive public documentation, community contributions and openly available code help Claude understand the Grafana ecosystem deeply.